"Is there a special configuration language to learn?" wonders a contractor moving a dental-lab order assistant from raw API calls to files in a repository.

There isn't one. In `ant apply` (CLI 1.30.0 or later), a resource file holds the request body that would go to that kind's create endpoint on the Claude API, and it can be written as YAML, JSON or Markdown. The bodies the contractor already has can become files.

Skills are the one exception. A skill is a directory with a `SKILL.md` at its root, conventionally under `skills/`, and it is uploaded as one bundle. For example, `skills/pr-summary/SKILL.md` carries `name` and `description` frontmatter:

```markdown
---
name: pr-summary
description: Summarize a pull request's changes and risks in the team's review format.
---

# PR summary

List what changed, why, and anything a reviewer should look at closely, in three short sections.
```